**Webhooks and polling compared**

An API integration can learn about changes in a remote system in two ways. With webhooks, the provider sends a request to the integrator's endpoint when something happens. With polling, the integrator calls the API repeatedly to check for new data. Anthropic's article "How to integrate APIs seamlessly", dated October 27, 2025, compares the two.

| | Webhooks | Polling |
|---|---|---|
| Timing of updates | Immediate | Introduces latency |
| Implementation | Requires webhook validation, idempotency handling and retry logic for failed deliveries | Simpler |
| API calls | Not listed as a cost | Increases API calls |

Validation is the check that an incoming webhook is legitimate. Idempotency handling ensures that processing the same event twice has the same effect as processing it once. Retry logic covers deliveries that fail.

The article does not name a winner. It says the choice depends on three things: latency requirements, data volume and infrastructure constraints. Webhooks buy immediate updates with extra engineering work, and polling buys simplicity with more calls and slower updates.

According to Anthropic, Claude can analyze a specific use case together with the API's constraints and recommend the approach that fits. The recommendation is not limited to one method, since it can be a hybrid strategy that combines webhooks and polling. A sample prompt from the article puts the question this way: "Compare webhook vs polling for real-time inventory updates".